**I'm new to this. My admin on our Claude Enterprise plan said Claude has its own browser now. Is there a plugin I need to download, and where do the web pages even show up?**

There's no plugin or extension to install for the built-in browser, because it is part of the Claude desktop app. Claude works in the app's side panel, so that is where the browsing happens. The requirement to remember is that the desktop app must be both open and online.

For sites that need a login, the built-in browser uses accounts that you sign in to inside it, or accounts that you import from another browser on your computer. Importing depends on your organization allowing cookie import.